A beekeeper who codes on weekends has registered his hive-notes iPhone app in the Claude Console and copied a string that begins with `clid_`. He doesn't know where in his Swift project it belongs.

The string is the client ID of his app integration, the registration used by App Attest, which lets a genuine iOS or macOS app call the Claude API without an API key. Apps use App Attest through a Swift package named Claude for Foundation Models, found at github.com/anthropics/ClaudeForFoundationModels. The client ID is passed to the package's `.appAttest(clientID:)` configuration:

```swift
.appAttest(clientID: "clid_...")
```

Before planning a release, he should know the package's status. Claude for Foundation Models is in beta, it requires the OS 27 betas, and its APIs might change during the beta.